Resumable Messages (beta) change which instructions govern five stop reasons in the Claude Messages API. With the feature, one turn can span several requests. A request that enables it should be handled by the Resumable Messages steps rather than the standard steps and code samples whenever `stop_reason`, the field explaining why Claude stopped, is `max_tokens`, `tool_use`, `pause_turn`, `refusal` or `model_context_window_exceeded`. For instance, the usual `pause_turn` step of sending the assistant content back is replaced by that feature's procedure.